New certificate files are ready, but a weather analytics startup's developer doesn't know where the Kubernetes cluster keeps the old ones. The cluster runs a Helm install of an MCP tunnel for Claude Enterprise, using the startup's own certificates.

The server certificate lives in the `tunnel-tls` Secret that `serverCertSecret` names. Once the new certificate has passed its check, run this from the directory that holds the new `tls.crt` and `tls.key`:

```bash
kubectl -n mcp-tunnel create secret generic tunnel-tls \
  --from-file=tls.crt --from-file=tls.key --dry-run=client -o yaml |
  kubectl -n mcp-tunnel patch secret tunnel-tls --patch-file /dev/stdin
```

An install with another install name uses that name in place of `mcp-tunnel`. Afterwards, the `mcp-proxy` log shows `TLS certificate reloaded` within 2 minutes. If the pods are in `Init`, delete them so that they restart, and skip the log check.